**Confirming that thinking and effort settings reach tau2-bench's agent call**

Before sweeping models on tau2-bench, one needs evidence that the patch injecting thinking and effort settings into the agent's call really works. Running two or three tasks with those settings switched on, and again with them off, provides it. The fastest thing to compare is cost, as shown in the `Agent Performance Metrics` panel that appears in the terminal. This step is the pre-sweep sanity check of the eval-audit-and-sweep skill from Anthropic's "Picking the Right Model" workshop.